**Keeping gateway traffic off the HTTPS proxy**

A request from Claude Code that passes through an HTTPS proxy on its way to a self-hosted Claude apps gateway bypasses the CLI's pinned-certificate check. That check compares the gateway against a fingerprint of its TLS leaf certificate, recorded for each hostname at the first connection. It covers three kinds of traffic: sign-in, silent session refreshes, and managed-settings fetches, whereas inference requests rely on standard TLS validation with no pin. To keep requests direct so the pin is checked, list the gateway host in `NO_PROXY` on developer machines.